**I assumed the DeepL plugin for Claude was purely a translator, so I'd need something else to polish my writing or make it sound more formal. Is that right?**

No, translation is only part of what it offers. The DeepL plugin in the Claude marketplace also lets you control formality and tone, and it can rephrase or correct your writing. Its listing says all of these functions work from chat, alongside the translation of text and entire documents across 100+ languages. Two of the plugin's tools are named after the editing functions: `rephrase-text` for rephrasing and `correct-text` for correcting. Translation has its own tool, `translate-text`.